### C# names for the EFS workspace storage fields?

*Creating the workspace through the Admin API from C#. Which properties take the bucket, and do I need both?*

Set both, to the same bucket. An Enterprise Frontier Safeguards (EFS) workspace created with the Claude Platform Admin API has two storage fields:

| API field | Java, PHP | C#, Go |
| --- | --- | --- |
| `safeguards_storage` | `safeguardsStorage` | `SafeguardsStorage` |
| `transcripts_storage` | `transcriptsStorage` | `TranscriptsStorage` |

In C#, you want `SafeguardsStorage` and `TranscriptsStorage`, each naming your company's bucket. Having two fields isn't an invitation to use two buckets. If they name different buckets, Transcripts (readable copies of prompts and responses) and Safety Cases might not arrive. Use a bucket that can receive both.